# Review comments on a history-pruning patch for a Claude API coding agent

**The patch.** After each turn, the application deletes old test logs from the earlier turns that it resends to the Claude API. It also turns on tool search for the agent's six small tools.

**Comment 1: the prune needs a gate (blocking).** Rewriting earlier turns on the client has two effects. The prompt cache breaks from the edit point on. In addition, on models that run the preserved-thinking check, the thinking that follows the edit is invalidated. The prune must be conditional on whether the configured model runs that check.

**Comment 2: prune less often, or move it to the server.** Logs piling up across a long loop are a real cost, and context editing or compaction handles them server-side. Where a client-side prune is allowed, it belongs at natural boundaries, not after every turn. Every edit, by either route, breaks the cache from that point. Short sessions should skip clearing altogether, as should sessions that still need the logs.

**Comment 3: consider a subagent for the test run.** Running the suite and reading its output is one self-contained step with bulky intermediates, which is the shape that a subagent fits, optionally on a cheaper model. Hold off if the deciding model needs the raw logs to judge a fix well.

**Comment 4: drop tool search.** Tool search with `defer_loading` is meant for many or heavy tool schemas. These six total about 2K tokens, far under the threshold of roughly 10K schema tokens below which the search step is just overhead.

**Process.** Please split the work into one diff per lever, so that effects attribute and a revert is clean.